Two instructions come up during a session in a fitness-coaching app on Claude Opus 5.6. The member switched to metric units, which should last. The member is between sets right now, which should shorten only the next answer.

In the Claude Messages API, the `clear_at` field on a `role: "system"` message decides how long its text is delivered. It has two values. `"never"`, the default, renders the message (the model receives its text) at its position on every request that includes it. `"next_user_message"` makes it turn-scoped, so it renders only until a later user message exists.

```json
[
  { "role": "system", "content": "The member now uses metric units." },
  { "role": "system", "clear_at": "next_user_message", "content": "The member is between sets: one sentence only." }
]
```

Turn-scoped messages are in beta, on the models and platforms that support mid-conversation system messages, and need the `mid-conversation-system-clear-at-2026-08-21` beta header.